**I'd like a fixture that mimics the admin's Test connection click. What should its fields hold?**

Build it around missing identity. When an administrator tests an Inference hooks endpoint (a Claude Enterprise feature), the request reaching your AI security server has `source.application` set to `config-test`. Its `actor.id` is null, and any request with a null `actor.id` has `actor.groups` null or absent. `source.client` can be `null` or absent as well, so cover both forms. The relevant fields can look like this:

```json
{
  "actor": { "type": "user", "id": null, "groups": null },
  "source": { "application": "config-test", "client": null }
}
```

That snippet is partial, not a full frame. Keep in mind that `config-test` doesn't always mean someone clicked the button: automatic circuit-breaker recovery checks use the same application value.